Each Claude Code session has a single band above the prompt, drawn as the `AbovePrompt` component, so two plugins that both render it end up competing for one space. The warning comes from the README of Token Weather, a mod in anthropics/claude-code-playground that uses the band to show a one-line weather forecast of how full the context window is. The README's wording is "One band per session."